A biotech company's IT developer is planning a single archive of Claude Enterprise sessions. Staff use Claude in many places: terminals, spreadsheets, the browser, Slack. She wants to build first on the parts that are settled and to label the rest as provisional.

The Compliance API's local session endpoints (users' machines and add-ins) and remote session endpoints (the cloud) differ in maturity by product.

| Status | Sessions |
| --- | --- |
| Stable | Cowork, Claude Code, Claude for Microsoft 365 |
| Beta | Claude Science; the Claude add-ins for Google Docs, Google Sheets, and Google Slides; Claude in Chrome; Claude Tag; the new projects experience |

Her first release can rest on Cowork, Claude Code, and Microsoft 365 sessions. The researchers' Claude Science work, browser sessions, and Google add-in sessions go in the provisional group. Both endpoint families take a Compliance Access Key with `read:compliance_user_data`.